**Finding which domain failed validation**

When a domain in a web tool list is badly formatted, Claude Managed Agents (beta header `managed-agents-2026-04-01`) points to it by list and index, counting from zero. Take this Python config entry:

```python
{"name": "web_fetch", "allowed_domains": ["127.1"]}
```

Its first item is an IP address, the case reported as `allowed_domains.0: IP addresses are not supported; provide a plain hostname like "example.com"`. The check happens on agent create and update, and on any session create or update that includes `tools`. Format and limit violations come back as a 400 `invalid_request_error`.